**Getting `/plan` to run after a cloud session refuses it**

Opening a fresh session at https://claude.ai/code and entering `/plan` in it is the way forward when a Claude Code cloud session won't start the command because it wants a session that only your account can send to. This fix is specific to cloud sessions. The error that calls for it reads `/plan didn't start. Type it yourself in a session that only your account can send to`.